Before approving a new tool, Farida, the operations manager at an asset management firm, has to write a short summary of what it is for. An analyst has asked to use a Claude add-on for stock research, and Farida needs the list of jobs that it claims to cover.

The marketplace listing for the Equity Research plugin for Claude names four uses, each with an example prompt. Earnings Analysis is illustrated by a request to compare AAPL's earnings results with consensus estimates. Initiating Coverage is illustrated by a request to draft a report on Shopify with a bull/bear framework. Idea Generation comes with a request to screen for high-conviction ideas in enterprise software. Morning Note comes with a request to summarize overnight developments and key catalysts.

Farida's summary can therefore record those four named uses and attribute them to the listing at claude.com/marketplace/plugins/equity-research.